After a quick verdict on a feature question, a junior product lawyer is left asking what to do now: write something, raise it with someone senior, or leave it alone for a while.

The `is-this-a-problem` skill, from the product-legal plugin in Anthropic's `claude-for-legal` repository, tells Claude to end with a next-steps decision tree, a set of options defined under `## Outputs` in the plugin's CLAUDE.md. The tree has five default branches:

- draft the X
- escalate
- get more facts
- watch and wait
- something else

These defaults are described as "a starting point, not a lock-in." Claude is meant to customize the options to what the skill just produced, so the branches fit the triage call that was made. The choice itself stays with the attorney, as the skill puts it: "The tree is the output; the lawyer picks."